A key kept in Google Cloud KMS is identified to the Claude API by its full resource name, and nothing else about the key is needed to create an external key config for it. When calling `POST /v1/organizations/external_keys`, put that resource name in `key_name` and mark the provider with `type: "gcp"`; the two fields make up the Google Cloud `provider_config`.

```json
"provider_config": { "key_name": "<full resource name of the Cloud KMS key>", "type": "gcp" }
```